`headers_wo` is absent from the configuration Terraform generates when you import an `anthropic_beta_telemetry_destination` with the Anthropic Terraform provider. The reason is that the API never returns header values. The imported destination still keeps the request headers it sends to your observability platform, for example that platform's API key. To put those headers under Terraform's control, set `headers_wo` together with a new `headers_wo_version` in one apply.